**Q: Building a dashboard table from the Compliance API's Security posture results. Which fields identify a control and its status?**

Three fields come with every control that the Security posture results endpoint lists: `id`, the control's identifier, which is the same for every organization; `display_name`, its readable name; and `rating`, its result. Handle four values of `rating`:

- `passed`: the control meets the recommended value, or an attestation of Completed or Accepted risk is in effect.
- `failed`: it misses the recommended value or is attested as Failed.
- `not_attested`: a manual control has no attestation in effect.
- `descriptive`: the control is not rated.

Two cautions apply. An accepted risk counts as `passed` although the control is not in place, and an automatic control attested as Completed while its check fails is `failed` in the response.